**Before I ask an Owner for a setup token on the correct Claude Enterprise MCP tunnel, is there anything to check? Our CA came from the setup component.**

Yes, check that the tunnel has space. A certificate authority (CA) created by setup needs two things on the correct tunnel: room under the tunnel maximums, and a setup token. Room comes first. Have the Owner look under **Certificates** on that tunnel's page in claude.ai. If two other CAs are listed and aren't revoked, revoke an unused certificate on that tunnel.

With space available, ask the Owner for the setup token. Helm installs then store it in a Secret named `tunnel-setup`. None of this is needed when the domain was the only wrong value.